**Keeping a small model in the app while diagnosing with a stronger one**

An app may deliberately run on a lighter Claude model, and its eval should keep measuring that model. Figuring out why cases fail is a different job, and a more capable model is often worth using for it. The app's model stays fixed as the model under test, while the stronger one goes through the eval transcripts and suggests edits. In the `/claude-api hillclimb` loop, this split is permitted so long as the user raises no objection.